**Q: We've tried making Claude quieter, but we'd rather not have it in this Slack channel at all. I assume only an admin can kick it out?**

Usually any member can do it. To end Claude Tag's presence in a channel, run this command there:

```text
/remove @Claude
```

After that, Claude can no longer read or post in that channel. The command is open to all members unless your Slack admin restricts it. It is the step to take when quieting a thread or switching the channel to mention-only replies isn't enough. Admins have further options for restricting where Claude Tag operates, up to removing it from the workspace completely.